Moving a repair note into an archive folder fails in an apartment-maintenance bot, although saving and editing notes work. Its handler reads `path` from every request, and the move request has no such field.

The bot runs `claude-opus-5-6` with the Claude API's memory tool, whose commands arrive in the `input` of a `tool_use` block for the application to execute. Alongside `command`, each write command has its own fields:

| `command` | Fields |
|---|---|
| `create` | `path`, `file_text` |
| `str_replace` | `path`, `old_str`, optional `new_str` |
| `insert` | `path`, `insert_line`, `insert_text` |
| `delete` | `path` |
| `rename` | `old_path`, `new_path` |

Moves of files and directories go through `rename`, the one command in this list without `path`:

```json
{
  "command": "rename",
  "old_path": "/memories/unit4_leak.txt",
  "new_path": "/memories/archive/unit4_leak.txt"
}
```

The handler should dispatch on `command` first, and it must validate both paths so that neither leaves `/memories`.